**`spinnerTipsOverride` additions in Claude Code 2.1.247**

The `spinnerTipsOverride` setting was extended in Claude Code 2.1.247, released August 26, 2026. It gained structured tip entries, plus two further options, `tipsFile` and `label`. Together these let organizations rotate tips of their own alongside the built-in spinner tips. Each entry had these fields:

```
{id, text, cooldownSessions, priority}
```